**Turning overlapping review reports into one fix**

Findings from parallel reviewers need merging and checking before anyone acts on them. For a code change in a Claude Managed Agents (beta) multiagent session, the agent that wrote the change does this: it de-duplicates the findings, verifies each against the code, applies the fix and writes the summary. The delegated parts are review, handled by several read-only threads sharing one brief, and testing, handled by a test writer with a self-contained brief. This arrangement is the engineering pattern of a lead with dedicated specialists.